To check a change to the Anthropic SDK for Rust against the project's test suite, a contributor needs Node.js on the machine, because the contributing guide names it as a requirement of the tests. With Node.js available, a single script from the anthropics/anthropic-sdk-rust repository starts the run, and that script is `./scripts/test`:

```sh
./scripts/test
```